**`ANTHROPIC_GOOGLE_CLOUD_BASE_URL`**

`ANTHROPIC_GOOGLE_CLOUD_BASE_URL` is an optional Claude Code environment variable for Claude Models on Google Cloud (Anthropic managed). Normally Claude Code builds a base URL from the project, location, and workspace ID, and this variable replaces that URL, for example with the address of an LLM gateway. Claude Code then appends the API path, such as `/v1/messages`, to the value you set. With this variable set, `ANTHROPIC_GOOGLE_CLOUD_WORKSPACE_ID` is no longer required.